A cloud administrator moved her company's Claude Code usage from the Anthropic API to Amazon Bedrock. Afterward she noticed that outgoing model requests no longer carried the identifier tying them to a trace.

With beta tracing active, Claude Code adds a `traceparent` header to model requests from the conversation and from subagents. The header holds the context of the `claude_code.llm_request` span, the record of that API call. It is added automatically for requests sent directly to the Anthropic API, or to Claude Platform on AWS with `ANTHROPIC_AWS_BASE_URL` unset.

On Amazon Bedrock, Google Cloud's Agent Platform, Microsoft Foundry, or Claude Platform on AWS with `ANTHROPIC_AWS_BASE_URL` set, she must ask for it:

```bash
export CLAUDE_CODE_PROPAGATE_TRACEPARENT=1
```

Tracing must already be on through `CLAUDE_CODE_ENABLE_TELEMETRY=1`, `CLAUDE_CODE_ENHANCED_TELEMETRY_BETA=1`, and `OTEL_TRACES_EXPORTER`.